A 404 `not_found_error` from the Claude API with the message ``Workspace `<uuid>` not found.`` says that the workspace named in the `anthropic-workspace-id` header is outside the Developer API key's reach. The workspace might not exist, or the key might work only in a different one. For a key scoped to the organization, the owner may lack access to that workspace. The message prints the workspace's UUID, not its `wrkspc_` ID.